"The Expert Friend", meaning technically deep but never condescending, is the example that Tribe AI's Brand Voice plugin for Claude Cowork gives of a brand archetype. Generated guidelines record such an archetype together with a quick sketch of who the brand would be as a person and the core values that come through in its voice. In the plugin's guideline template, these three items sit under the heading Brand Personality.